A prep summary for tomorrow might put an external quarterly review under "Needs Prep" with a related email thread, place a team sync with no room under "Missing Logistics" with an available room suggested, and file a standup that already has a Zoom link under "Ready to Go." Grouping meetings this way, by how much attention each one needs, is what you get when you ask the Claude in Chrome extension to go through the next day's calendar.